Zoom's official OpenAPI specs describe only a small subset of Zoom's 600+ endpoints, according to the OpenAPI reference in the partner-built Zoom plugin for Claude (anthropics/knowledge-work-plugins). The reference lists eight covered areas: Meetings, Users, Accounts, Groups, Reports, Webinars, H.323 Devices and IM Groups. A client generated from these deprecated specs is therefore limited to endpoints from those areas.